**Q: We opened our API account in September 2026 and use Claude Sonnet 5.5. A friend with an older account edits his system prompt mid-conversation without trouble. Can we?**

No, because your account counts as new under preserved thinking, the Messages API rule that protects the context around thinking blocks (encrypted records of Claude's reasoning). On Claude Fable 5.1, Claude Opus 5.5, Claude Sonnet 5.5, and Claude Haiku 5.5, it applies only to API accounts created on or after August 31, 2026 (00:00 UTC). Those accounts can no longer edit the messages, tools, or system prompt around a thinking block during a multi-turn conversation. Accounts created before that date are exempt on these four models, though not on Claude Fable 5.2 or Claude Mythos 5.2.